`ClaudeAgentOptions` in the Python Claude Agent SDK configures an agent that carries its own commit rules. The `settings` value is a JSON string that turns off Claude Code's git instructions and empties both `attribution` keys, `system_prompt` appends the rules to the `claude_code` preset, and `allowed_tools` permits `git commit`.

```python
import asyncio
from claude_agent_sdk import query, ClaudeAgentOptions


async def main():
    async for message in query(
        prompt="Commit the staged changes for ticket PROJ-142",
        options=ClaudeAgentOptions(
            system_prompt={
                "type": "preset",
                "preset": "claude_code",
                "append": "Write commit messages as: <ticket id>: <summary>. Add no trailers.",
            },
            settings='{"includeGitInstructions": false, "attribution": {"commit": "", "pr": ""}}',
            allowed_tools=["Bash(git commit *)"],
        ),
    ):
        print(message)


asyncio.run(main())
```